**Checking Meta ad performance and connections through QuickDesign**

Performance analytics for Meta ads are available in the QuickDesign CLI through three commands, `insights`, `report` and `radar`; fresh grades from the last of these require the `--compute` flag. To see what is connected, a user runs `accounts` for ad accounts, `pages` for Facebook pages and `pixels` for pixels. Campaign and ad-set listings come from `campaigns [--account]` and `adsets`, and stored Meta account settings from `settings`. Every one of these sits under the `meta` group, which also deploys designs to Meta.